Consider a coding assistant on the Claude API whose every turn includes one system prompt and a fixed set of tool definitions. When it asks for a summary of the conversation, that call should repeat the same prompt and the same tools, since differences invalidate the thinking in retained turns on models with preserved thinking. Matching both is one of the requirements for a request with `"compaction": {"type": "summarize"}`, the parameter of the on-demand compaction beta (header `compact-2026-09-04`).